Librarians at a university edit the description of a catalogue-lookup tool from an admin page, and the change reaches every open chat in their Claude Haiku 5.5 reference assistant on the next request. The tool's name stays the same, but the text differs from what was sent earlier. Preserved thinking on the Claude API records the set of `tools` in each `thinking` block's `signature`, so the edited text invalidates reasoning in those chats.

The fix depends on one beta. Where `inline-tools-2026-09-15` is not available, the recommendation is to freeze each tool's text for the life of the conversation: save the definitions used on the first request and replay them on every later one. An ongoing chat then carries a stale description, but it stays valid, and new chats pick up the edit. Where `inline-tools-2026-09-15` is available, the app sends the changed tool definition by value instead.